In `SKILL.md`, the main file of an Agent Skill, the `description` field is what Claude uses for selection. Every Skill has exactly one such field. Claude may be choosing among 100+ available Skills, so the text needs enough detail to let it determine when this particular Skill is the right one. Implementation details, meaning how the work is carried out, belong in the rest of `SKILL.md`.